BrightHire's listing in the Claude marketplace names 11 tools. In the order shown, they are:

- `search`
- `get_scheduled_interviews`
- `get_interview_context`
- `get_interview_summary`
- `get_call_ai_notes`
- `get_transcripts`
- `get_candidate_summary`
- `get_scorecards`
- `get_job_description`
- `get_interview_guide`
- `get_coaching_report`

The first tool, `search`, is the only one whose name lacks the `get_` prefix that the other ten share.